**`/bg` and `←` for backgrounding a session**

`/bg` moves a Claude Code session you already have open into agent view, the research preview screen for background sessions. Run it inside the session:

```text
/bg
```

Pressing `←` on an empty prompt backgrounds the session and opens agent view in one step. Either way, the session keeps running and appears as a row alongside the ones you dispatched. In a fresh session with no messages yet, `/bg` asks you to send a message first, while `←` works right away.